**Rust error rules in anthropic-sdk-rust**

The CLAUDE.md contributor file in Anthropic's repository anthropics/anthropic-sdk-rust, home of the Anthropic SDK for Rust, sets three error rules for Rust code. Library code doesn't panic on what the API, the network or the environment gives it. An error message says what happened, written in lower case and without a full stop. The `Debug` and `Display` output of a value never shows a credential.